**Q: Beyond tasks, can Claude read or write the docs we keep in ClickUp? Which tools cover that?**

It can do both through the ClickUp plugin listed in the Claude marketplace on claude.com, which provides three document tools. For reading there is `readDocument`. To change a page of an existing document, the plugin has `updateDocumentPage`. New material is handled by `createDocumentOrPage`, whose name covers creating either a document or a page. The listing's description counts documents together with tasks as things that you can search, create and retrieve through natural language commands.